**Q: My Gmail is a mess of invoices and receipts mixed in with everything else. Is there anything in the Claude Agent SDK demos that sorts those out?**

Yes. The email-agent demo in the anthropics/claude-agent-sdk-demos repository includes the Accounting Email Listener, a Python script named `accounting_email_listener.py`. It watches a Gmail account, picks out the messages that relate to accounting, and tags them with a label called 'finance' so they are easy to organize. You don't have to make that label yourself, because the script creates a green 'finance' label and applies it to each email that matches.